An app developer, Keiko, embeds a Windows sandbox in her editor plugin. On one tester's machine, a folder meant to be off limits can be read by sandboxed commands, and the tester asks whether the plugin opened it.

Anthropic Sandbox Runtime (srt) on Windows (alpha) labels this `unprotected`: an exclusion whose deny cannot be written and whose own access list lets the sandbox account read it. It was readable to that account before the profile read grant and would be without it. The sandbox account can open any path whose own access list admits it, whatever the directories above say. The grant did not open the folder and cannot close it, but its owner or an administrator can.

The session starts. `SandboxManager.getWindowsProfileReadWarnings()` returns a `profile_exclusion_unprotected` warning naming the paths, and the srt README says to show it, so Keiko's plugin should display it to the tester.